A student is building a Claude Code mod that counts how many tool calls happen while he studies a codebase. He keeps the tally in a variable declared at the top of the module:

```js
let count = 0
```

Every time he saves a small change and the module reloads, the tally drops back to zero, and he has started jotting the number on paper before editing.

Nothing is broken. Claude Code re-initializes module-level variables on each reload, so that line runs again and the earlier value is gone. A value that has to survive a reload belongs in `$.state` or `$.store`, and moving the counter into one of them fixes the reset. He should also know that `$.state` has a limit of its own: `/clear`, `/resume` and `/branch` each reset it to its defaults.